**Q: How do I quote a hook's script path inside JSON? Claude Code says my hook "needs quotes around a path with a space".**

Wrap the script path in double quotes within the hook's `command`, and escape those inner quotes with backslashes because the value is itself a JSON string:

```json
"command": "python3 \"${CLAUDE_PLUGIN_ROOT}/hooks/check.py\""
```

The quotes go around the whole path, placeholder included, while the interpreter `python3` stays outside them. Make the edit in the hook that runs the script named in the notification's parentheses.

Claude Code raises this notification for an `asyncRewake` hook in shell form when an interpreter is followed by an unquoted path placeholder that resolves to a path containing a space. In that situation the script didn't run.